**Five effort levels reported by the Anthropic Terraform provider**

Five effort levels are described for each model that the Anthropic Terraform provider (`anthropics/anthropic`) lists: `low`, `medium`, `high`, `xhigh` and `max`. Every level is a nested attribute, and beside them is a read-only `supported` Boolean covering effort (`reasoning_effort`) as a capability. All six members belong to `items.capabilities.effort`, part of the `anthropic_models` data source.

```
items.capabilities.effort.supported
items.capabilities.effort.low
items.capabilities.effort.medium
items.capabilities.effort.high
items.capabilities.effort.xhigh
items.capabilities.effort.max
```